A morning brief in Claude Tag is a routine, meaning scheduled work, that you set up in a direct message (DM) with Claude. Open the DM and say hello, following the prompt if Claude asks you to connect your Claude account. Next, name the channels where your work happens and the people whose messages matter most, or ask Claude to search the workspace and propose channels to follow. Finally, request the brief in one message that states when, what to watch, and what to bring back.